**`send_query()` in the Claude Cookbook chief of staff example**

`send_query()` is the async Python function that wraps the agent loop of the Claude Cookbook's chief of staff agent (published September 12, 2025, built on the Claude Agent SDK). It is imported from `chief_of_staff_agent.agent`, and one awaited call runs the combined demo and returns a result together with the list of messages.

```python
from chief_of_staff_agent.agent import send_query

result, messages = await send_query(
    "/budget-impact hiring 3 senior engineers. Save your insights by updating the 'hiring_decision.md' file in /output_reports or creating a new file there",
    output_style="executive",
)
```

Its four parameters are `prompt`, `continue_conversation`, `permission_mode` and `output_style`. It belongs to the example project rather than to the SDK package.